User, task, output and a measurable quality threshold are the four parts that define the job an AI will do in an enterprise program. Alongside that definition sits a lightweight model of total cost of ownership, which is to be built before the pilot. Anthropic and Accenture share both in their guide "Deploying AI from pilot to production," announced in September 2026.